**Team memo: rules for updating the Anthropic Go SDK dependency**

Our Go services call the Claude API through the Anthropic Go SDK. This memo sets out how we treat the two kinds of update that matter.

*Major updates change the API version.* Each request to the Claude API is handled under some API version. The SDK chooses it for us: it sends the version that was current on the day its major version shipped. As long as we stay on one major version of the SDK, our API version stays where it is. To adopt a newer API version, we move to a newer major version of the SDK. The `2026-10-21` API version is the concrete case. Release 2.0.0 is the earliest one that uses it, and that release lives at a module path ending in `/v2`:

```bash
go get github.com/anthropics/anthropic-sdk-go/v2
```

```go
import (
	"github.com/anthropics/anthropic-sdk-go/v2" // imported as anthropic
)
```

Schedule such a move as a migration with its own ticket, because both the Go library and the API version underneath it change together.

*Minor updates still get a review.* The package generally follows SemVer (semantic versioning, where breaking changes normally wait for a major release), but there are exceptions. One concerns library internals: Go may let us import a symbol because it is technically public, even though it was never intended or documented for use outside the library. A minor release is allowed to change such a symbol in a backward-incompatible way. Reviewers should therefore flag any code of ours that depends on undocumented internals and ask whether a documented function can do the same job.